**Before and after: health data work in the IRC's Claude pilot**

The International Rescue Committee (IRC) piloted dashboards built with Claude for its health teams, with Burkina Faso as one pilot site. Anthropic's case study describes what changed and what stayed the same.

**Unchanged: data collection.** The IRC cannot decide what data is gathered or in what form, because national ministries of health operate most of the facilities it supports. Formats differ by country and even between sites in one region. Across much of sub-Saharan Africa, numbers start in paper registers, occasionally enter the digital health system DHIS-2, and more often wait for IRC staff to type the aggregates into Excel.

**Changed: the work done on that data.**

| Task | Before | With the dashboard |
|---|---|---|
| Analysis and slides for senior management (one program user) | A full day | Under 30 minutes |
| Portfolio-level synthesis (according to a senior program coordinator) | More than a month of manual Excel work | Immediately available |
| Indicators informing the pilot health team's strategic planning | Two or three | All core indicators |
| Building and customizing an HTML dashboard | Would have required engineers and been costly, said Kristy Crabtree | The team prototyped and adapted the tool directly with Claude |

Crabtree, who is the IRC's global lead of technology for programs, said the traditional route would not have been taken at all, because so many facilities would need their own visualizations. She also observed that health care workers began asking how to think strategically as early as their first data review meeting.

The pilot's feedback surveys point the same way. Every health and measurement respondent reported working more efficiently. Half were saving four or more hours per month, and a further 30% were saving two to three hours.